Holding the keys is separate from controlling safety review. A qualifying Claude customer can keep the encryption keys for Anthropic's retention store in its own key management system (KMS), which settles who has custody of those keys. Doing so gives no control over the narrow review that Anthropic performs on flagged content. The option that provides this key custody is customer-managed encryption.